To work out which Claude API requests fall under the data handling terms of threshold compaction (the beta for automatic summarization at a token threshold), check the endpoint and the parameter together. The terms grant zero data retention eligibility, restricted for Covered Models, and give no HIPAA eligibility. They name a single applicable endpoint: `/v1/messages`, when the request uses `context_management`.